**I added a config entry disabling web search on my Go Managed Agents agent. That covers both web tools, right?**

That entry addresses one of them. The agent toolset in Claude Managed Agents has two web tools, `web_search` and `web_fetch`, and in the Go SDK each gets its own entry in the toolset's `Configs` slice, the place for per-tool settings. Use `OfWebFetch` for one and `OfWebSearch` for the other, with `Enabled` set through `anthropic.Bool(false)`:

```go
OfAgentToolset20260401: &anthropic.BetaManagedAgentsAgentToolset20260401Params{
    Configs: []anthropic.BetaManagedAgentsAgentToolConfigParamsUnion{
        {OfWebFetch: &anthropic.BetaManagedAgentsWebFetchToolConfigParams{Enabled: anthropic.Bool(false)}},
        {OfWebSearch: &anthropic.BetaManagedAgentsWebSearchToolConfigParams{Enabled: anthropic.Bool(false)}},
    },
},
```

This block sits inside an `anthropic.BetaAgentNewParamsToolUnion` in the `Tools` field that you pass to `client.Beta.Agents.New`.